Under the charts reference of Anthropic's claude-tag-oncall plugin, every chart is saved at 200 dpi or more, because the common default of 100 dpi is blurry in Slack. The reference also adds a visual check. Before posting, Claude opens the saved PNG and looks at it to confirm that nothing is clipped, that no labels overlap, and that the takeaway is visible at Slack preview size.